`inference_data_privacy.transcripts_storage` is an attribute of `anthropic_beta_workspace`, the resource in the Anthropic Terraform provider (a public beta) that manages a workspace along with its still-in-beta arguments. It decides where copies of the workspace's transcripts and its cases, meaning Anthropic's safety findings about those transcripts, are sent. The attribute holds three nested attributes, all optional: `external`, `internal` and `none`. With `external`, copies go to a named External Storage once the attach takes effect. With `internal`, there is no External Storage and no copies are made.